A language-learning company already runs its agents' tools on its own machines while Anthropic runs the rest. One agent grades essays submitted by strangers, and another maintains internal course files. They sit in separate workspaces and environments. Now the team wants to bring the whole backend in-house and reuse its security checklist.

For self-hosted Claude Managed Agents, the security model for self-hosted sandboxes still applies, with two differences. First, whatever that model assigns to Anthropic becomes your responsibility, including securing the server, hosting memory stores, and detecting unusual usage. Those items move into the team's column on the checklist.

Second, the separation has to go further. The sandbox model suggests a workspace and environment for each trust boundary, but here each trust level needs its own deployment. The essay grader and the course-file agent each get separate servers, database, and sandboxes.